**In review** appears as the status after you submit a Sign in with Claude OAuth app (beta), unless Anthropic approves the app at once. The status doesn't interrupt your test users, who keep the ability to sign in. When the review ends, Anthropic usually sends the result by email, and the recipient is the person who published the app.